**Reliable complex operations without writing code**

Complex operations go more reliably when Claude runs code than when it works from written instructions only. A person building a Claude skill by chatting with Claude gets that code without programming: describing the task is sufficient, since Claude spots the parts that call for code and generates it automatically. The executable files that result are the skill's scripts.